Some security controls have no recommended value, and others have no current value to report. The example Security posture response from Claude Platform's Compliance API includes both situations, abridged here:

```json
{"id": "allowed_invite_domains", "status": "descriptive", "rating": "descriptive", "desired_state": null}
{"id": "oauth_conditional_access", "setting_name": null, "status": "not_attested", "rating": "not_attested", "current_value": null}
```

Neither control is rated `passed`. A parser that branches on a control's result has to allow for `descriptive` and `not_attested` in the `rating` field.